**Q: I'm new to this and honestly don't know what our old application is built on. Will the code-modernization plugin's assessment work out the tech stack for me?**

It has a step for that. In Single-system mode, the `modernize-assess` command of Anthropic's code-modernization plugin for Claude Code builds a technology fingerprint, backed by file evidence. It records five things:

- Languages, frameworks and runtime versions.
- The build system and the locations of manifests.
- Data stores, such as schemas, copybooks, DDL and ORM configs.
- Integration points, such as queues, APIs, batch interfaces and screen maps.
- Whether tests are present, with a rough signal of their coverage.